**Decision guide: which Lawtern skill fits a legal problem?**

Lawtern is a Claude marketplace plugin for Polish and EU law. Four of its skills can each receive what looks like a plain legal problem, and the choice among them depends on what is being asked. Lawtern's listing states that its answers are informational and are not legal advice.

**Is the request broad, or does it cross several fields of law at once?** Start with `asystent`. This entry-point skill works out what the task is, establishes the facts that are missing, and directs the work to the appropriate Lawtern skill.

**Is it a legal question that needs an answer?** Use `pytanie-prawne` ("legal question"). It answers under Polish or EU law, and its fields include civil, labor, real estate, inheritance, family, criminal and petty offenses, consumer, tax, administrative and data protection law.

**Is the interest in what courts have ruled?** Choose `orzecznictwo` ("case law"). Its research reaches Polish courts, the Court of Justice of the EU (TSUE in Polish) and the European Court of Human Rights (ETPCz). It gathers material for a pleading, reports the state of case law, sets out arguments for and against a thesis, summarizes a judgment and checks case reference numbers.

**Is the matter before a court or an authority under Polish law?** Turn to `spory` ("disputes"). Its work includes analyzing a statement of claim or other pleading, assessing the chances, and handling a response to a claim, a reply, an objection, an appeal or a statement of claim. It also covers the chronology of case files, criminal files among them.